A product engineer asks Claude Code to help him build a customer-support agent on the Claude API. He had assumed the result would be a loop he runs on his own server, but the design comes back built on Managed Agents.

That is the default since Claude Code 2.1.326. The release changed the `/claude-api` skill so that it builds agents on Managed Agents by default.

The default has a stated exception: it applies unless he wants to host the agent loop himself. If running the loop on his own infrastructure is what he is after, he should say so when he uses `/claude-api`, because that is the case in which the skill does not default to Managed Agents.